**Shape of a paginated MCP list response**

A paginated list response in Model Context Protocol (MCP) specification version 2026-07-28 is a JSON-RPC 2.0 message whose `result` object holds both the page of items and `nextCursor`, the opaque token used to continue the list. In this example the items are in `resources`, and `result` also contains `resultType`, `ttlMs` and `cacheScope`:

```json
{
  "jsonrpc": "2.0",
  "id": "123",
  "result": {
    "resultType": "complete",
    "resources": [...],
    "nextCursor": "eyJwYWdlIjogM30=",
    "ttlMs": 300000,
    "cacheScope": "public"
  }
}
```